A script that installs Claude Code plugins and needs to know whether an install worked can read a field named `outcome`, whose value is either `ok` or `failed`. It arrives with two other guaranteed fields, `command` (the subcommand, for example `install`) and `message` (a readable description). The script should not assume that `pluginId`, `scope` or `failureCode` exist, because they are present only where relevant. All of this sits in a single JSON object on the final stdout line, and earlier lines may hold a marketplace-declared command, so only the final line should be parsed. Passing `--json` to `claude plugin install` produces this output.